Equal headcount with Claude access does not guarantee equal results at two investment firms. An analyst's gains depend on the setup the firm has built: the systems Claude is able to read from and write to, the share of the work Claude is trusted to complete, and whether the team has recorded its best methods in a place where anyone on it can run them. Anthropic makes this argument in its guide "The AI Investment Firm".